**Our help content is split between a crawlable docs site and an external CMS. Can one sync method feed both into a Zoom Virtual Agent knowledge base?**

The recommended approach uses a different method for each. In its knowledge-base sync pipeline scenario, the virtual-agent skill of the Zoom plugin (a partner-built Claude plugin in Anthropic's knowledge-work-plugins repository) matches the method to the kind of content.

For crawlable documentation, such as your docs site, use web sync. For the external CMS, or content management system, use a custom API connector, which handles pull/push synchronization. On timing, the skill recommends re-running the sync on your content release cadence, so the sync schedule follows the schedule on which you release content.